**Retrieve API Key (Admin API): requirements and limits**

Retrieve API Key is a Claude Admin API endpoint intended for programmatic key management. It requires an Admin API key and looks up one key in the organization by its ID:

```http
GET /v1/organizations/api_keys/{api_key_id}
```

The endpoint never returns the key's secret value. Users who want to view or create their own API keys go to the API keys page in the Claude Console.